The Anthropic Software Directory Terms govern submissions to Anthropic's directories. They apply when someone submits an MCP server, Skill folder, plugin, app, or other software, container, or data for inclusion in any Anthropic directory, repository, surface, or similar offering. The terms call the submitted item "Software" and refer to the places where it can be listed collectively as "Directories." An earlier version of these terms was titled the Anthropic MCP Directory Terms and Conditions.